# One agent or a coordinator with specialists? A decision guide for Claude Managed Agents

Claude Managed Agents (beta, `managed-agents-2026-04-01`) lets an agent act as a coordinator: its `multiagent` config lists other agents, called subagents or specialists, to which it can delegate work. Splitting a job this way is a choice rather than a requirement. The Claude Cookbook recipe "Multiagent: coordinate a specialist team", published May 3, 2026, says openly that a single agent holding all the tools could write its sales proposal. It uses three specialists anyway: a web researcher, a case-study picker and a pricing modeler. The questions below follow its reasons.

**Must one step stay away from certain sources?** Each specialist is created with only the tools that its role needs. The pricing modeler in the recipe has the pricing rules file and no web search, so it has no way to fetch a competitor's list price from the web. A single agent that also does the research would have search available while it works out the price.

**Does one step read a large amount of material?** Whatever a subagent reads is held in that subagent's context, and the coordinator receives a report back. A heavy reading task can therefore be delegated without filling the context that the coordinator uses to assemble the final document.

**Do the steps need someone to sequence them?** The coordinator chooses what runs first and which results pass to which specialist.

These three benefits (tool scoping, context isolation and coordinator-controlled sequencing) are the recipe's case for the team. A yes to any of the questions points toward the coordinator pattern.